**Comparing Verbs in the Tool Names of the beehiiv Connector for Claude**

Each tool in the beehiiv connector for Claude, the Claude marketplace integration that links a beehiiv workspace to Claude, has a name that starts with a verb. A tool is a named operation the connector offers, and sorting the names by verb sets the groups side by side.

| Verb | Tools |
|---|---|
| `get` | `get_ad_report`, `get_asset`, `get_author`, `get_automation`, `get_automation_email_content` |
| `edit` | `edit_automation_email_content`, `edit_page`, `edit_post`, `edit_post_content`, `edit_post_template`, `edit_post_template_content` |
| `duplicate` | `duplicate_post`, `duplicate_post_template`, `duplicate_product` |

Posts and post templates follow the same pattern. A post has `duplicate_post`, `edit_post` and `edit_post_content`, while a template has the parallel set `duplicate_post_template`, `edit_post_template` and `edit_post_template_content`. In both sets, one edit tool is named for the object and another for its content. The third `duplicate` tool is named for products instead.

Automations spread over more verbs. Besides the two `get` tools and the one `edit` tool in the table, the connector has `add_automation_step`, `delete_automation_step` and `delete_automation_trigger`. Steps therefore have both an add and a delete tool, and automation email content has both a get and an edit tool.

Two further names use verbs outside the table: `discover_publications` and `generate_image`.